**How does `anthropic_beta_deployments` show whether a repo is pinned to a commit or follows a branch?**

Through the two nested forms of `checkout`. In the Anthropic Terraform provider, a deployment's GitHub repository resource carries `items.resources.github_repository.checkout`, which describes what to check out. The `branch` form holds a `name` string, the branch name. The `commit` form holds a `sha` string, the full commit SHA. The two paths are:

```
items.resources.github_repository.checkout.branch.name
items.resources.github_repository.checkout.commit.sha
```

Both values are read-only in this data source. The default for `checkout` is the repository's default branch.